`ZoomMtgEmbedded.createClient()` creates a client for the Zoom Meeting SDK Web, and in React it should not be called in the component body. Placed there, it runs on every render, producing multiple SDK instances and memory leaks. The troubleshooting guide in the partner-built Zoom plugin (anthropics/knowledge-work-plugins) keeps the client in a `useRef` and creates it inside a `useEffect` with an empty dependency array, only when the ref is still empty.

```javascript
function App() {
  const clientRef = useRef<typeof client | null>(null);
  
  useEffect(() => {
    if (!clientRef.current) {
      clientRef.current = ZoomMtgEmbedded.createClient();
    }
  }, []);
}
```